# Worked example: one in-app survey in the compliance activity feed

An organization admin wants feedback on how teams use Claude and runs an in-app survey. Here is what each step leaves in the Compliance API feed, read with `GET /v1/compliance/activities`.

**Launch.** The admin sends the survey to a chosen audience. The feed records `claude_survey_created`, the type used both for a survey that opens immediately and for one given a scheduled start time.

**Responses.** Forty members answer. Each submission is logged as `claude_survey_response_submitted`, without the content of the answers. The admin's analyst counts 42 entries, which is possible because a retried submission can create more than one record for the same response.

**Early close.** With enough feedback in hand, the admin stops collection before the end date, and `claude_survey_closed` is recorded. Had the survey run to its end date, no event would have marked the ending.

**Export.** To read the answers, the admin downloads a CSV file, which triggers `claude_survey_responses_exported`. The file has one row per response, and each row contains:

- the member's email address
- the groups, department and cost center they were invited through
- the product they answered in
- the submission time
- their answers

One respondent has since left the organization, and that row's email is blank, as it is whenever the address is no longer available.

**Deletion.** Finally the admin deletes the closed survey. The action is permanent, removes every response collected for it, and appears as `claude_survey_deleted`.

For the number of responses, the CSV rows are the better count, since the submission activities can repeat.